A non-root `.claude/skills` directory, such as one inside a package subdirectory of a mounted GitHub repository, gets different treatment in Claude Managed Agents (beta) than the one at the repository root. Its skills are not announced to the agent at session start. They are not entirely out of reach, though: they can still surface when the agent reads files under that subtree.